`jsrsasign` is the library that the Zoom plugin's Next.js examples use to create the Zoom Video SDK session signature. The Zoom plugin is a partner-built Claude plugin in Anthropic's knowledge-work-plugins repository. Imported under the name `KJUR`, the library signs a JWT (JSON Web Token) on the server with the HS256 algorithm, using the secret in `ZOOM_SDK_SECRET`. The `payload` object holds the token's claims.

```typescript
import KJUR from 'jsrsasign';

const header = { alg: 'HS256', typ: 'JWT' };

const signature = KJUR.jws.JWS.sign(
  'HS256',
  JSON.stringify(header),
  JSON.stringify(payload),
  process.env.ZOOM_SDK_SECRET!
);
```